The Graphify plugin for Claude has three prerequisites: a Graphify account, access to an indexed workspace, and a repository that is ready to query. All three are required to use the plugin. The connection between Claude and Graphify is made through OAuth, so the user does not need an API key.